`/lbo`, the leveraged buyout modeling command in the financial-analysis plugin of Anthropic's anthropics/financial-services repository, accepts an argument. Its front matter hints at the expected input:

```yaml
argument-hint: "[company name or deal details]"
```

The command's instructions to Claude cover two cases. If a company name is provided as an argument, Claude is told to use it. Otherwise, Claude is told to ask the user for the target company and the deal parameters.